**Old paths and unblocked tools after an import**

A tool that a user had blocked on an old device is no longer blocked once they import their Claude Desktop on third-party (3P) export on a new one. The block is restored in the server's **Permissions** tab, reached by selecting the server under **Plugins > Your plugins > Show all**. Commands that still point to the old device's paths have a related cause: the export does not move the programs that local MCP servers run. Installing those programs at matching paths fixes this, and so does editing the paths in the config file.